Code review, testing and continuous integration (CI) are areas where some startups built their own agents, according to Anthropic's August 2026 "Claude Code guide for startups." Bug triage is one case: an agent takes it from the first pass through to proposing code changes, which Clay co-founder and CEO Kareem Amin said his company built. Multi-angle review is another. Founder Jack O'Hara described an agent that spreads out over a change and combines its findings as a senior engineer would, only faster than any single person. Its name is the "Translucent code reviewer."